The cloud platform where you use Claude decides which Anthropic C# SDK package to install from NuGet. On AWS, Amazon Bedrock needs `Anthropic.Bedrock`, while Claude Platform on AWS needs the beta `Anthropic.Aws`. Claude Models on Google Cloud also splits in two: the Google managed offering uses `Anthropic.Vertex`, and the Anthropic managed offering uses `Anthropic.GoogleCloud`, with a beta client. Microsoft Foundry users install `Anthropic.Foundry`.

```bash
dotnet add package Anthropic.Foundry
```